Launching a kids' edition of a music streaming service, an engineer drafts one Terraform file that makes a new Anthropic workspace and, a few lines below, a playlist agent meant to live in it. A single `terraform apply` can't do both. The Anthropic Terraform provider (in beta, with breaking changes expected) signs in before it plans, and the credential decides which workspace Claude Managed Agents resources go to.

The fix is two configurations. The first creates the `anthropic_workspace` using an organization-level credential. The second holds the agent, runs with a credential for the new workspace, and names that workspace through a declared variable:

```hcl
provider "anthropic" {
  organization_id = var.organization_id
  workspace_id    = var.workspace_id
}
```

With a login, federation profile or workspace-scoped key, `workspace_id` acts as a guard: the provider stops if the credential acts anywhere else.